**`workflow_run.status_running`**

`workflow_run.status_running` tells a Claude Managed Agents (beta) client to show a workflow run as running. A workflow run is the execution of a program that an agent wrote to run many agents. The event arrives when the run starts its work, which can be a while after `workflow_run.created`. It arrives again each time the run resumes after a pause at the budget. A resume after an interrupt might not send it, and a run that starts idle might get `workflow_run.status_idle` first.